An application can tell Claude which operations exist, along with the form of their inputs and outputs, and let Claude work out from the conversation which one to invoke, at what moment and with what arguments. The Claude API calls this division of labor tool use. It is best understood as a contract: the application defines what can be called, and the model decides on the calls.